**Our TRES Finance ledger is full of tiny repetitive entries and they make the ERP side messy. Is there something in the Claude Code plugin that can help condense them?**

Yes. The TRES Finance plugin for Claude Code includes a skill named tres-rollup-rules for this problem. It analyzes your organization's sub-transaction patterns in TRES Finance, picks out groups of repetitive transactions, and proposes rollup rules based on that data. A rollup rule consolidates a group into one aggregated entry per interval, and the interval is either daily or monthly. The stated aim is cleaner ERP integration. Beyond proposing new rules, the same skill can list the rollup rules that already exist and delete them. It needs the TRES Finance MCP connector.